**Are top-level usage numbers wrong for the rest of a compacted chat?**

*Q: I was told `usage.input_tokens` can't be trusted once a conversation has been compacted. Every later request includes the old summary block, so are they all off?*

Only requests that trigger a new compaction are affected. With threshold compaction on the Claude Messages API (beta header `compact-2026-01-12`), a `compaction` entry is added to `usage.iterations` solely when a new summary is generated during that request. Passing an earlier `compaction` block back incurs no additional compaction cost, and the top-level `input_tokens` and `output_tokens` remain accurate for such a request.

The presence of `usage.iterations` tells you nothing by itself, because every response includes it once the beta is enabled. Look for an entry with `"type": "compaction"`, or sum across the array on all requests.